Quality and successful adoption, not a user cap, are the reasons to bring people in gradually. An admin on a Team or Enterprise plan who asks how many users can be onboarded to Claude Design at the same time will find that no strict limit exists. The recommendation is still to onboard in phases rather than all together.